`configResponse.runningContext`, returned by `config()` in the Zoom Apps SDK, tells an app which Zoom surface it is running in. The zoom-apps-sdk skill of the partner-built Zoom plugin, in Anthropic's knowledge-work-plugins repository, describes `inMeeting` as the meeting sidebar, the most common context, with full meeting APIs available. `inMainClient` is the main client panel (the Home tab) and has no meeting context APIs. `inWebinar` is the webinar sidebar for a host or panelist, offering meeting and webinar APIs.

```javascript
console.log('Running context:', configResponse.runningContext);
```